Billed input in a Claude Messages API tool loop is larger for the second request than for the first. The second request is billed for four things: the tool definition, the question, the tool call and the tool result. A weather example on `claude-opus-5-6` shows the growth, with `input_tokens` at 610 for the first request and 720 for the second.

```json
"usage": { "input_tokens": 610, "output_tokens": 74 }
```

```json
"usage": { "input_tokens": 720, "output_tokens": 41 }
```